While reading old handover notes, the new infrastructure owner of a farm-equipment marketplace learns that one AWS account already has a data retention exemption. Connecting that account to the company's Anthropic organization was planned for the afternoon. It should pause until the Anthropic account team has been contacted. A linked cloud account is an AWS account, Google Cloud project, or Azure subscription that you prove you administer so that your Anthropic programs can apply there, and data retention is something to settle before linking. Talk to the account team first in any of three situations: the account already has zero data retention (ZDR), it has a data retention exemption, or you offer ZDR to your end customers. Setup opens with a step to check for reasons to wait, and only Anthropic can unlink an account afterward.